A market analyst drafting an investor note wants a number for how big an AI product has become, and she is tempted to use the 1.2 million sessions and more than 600,000 organizations in Anthropic's May 2026 Claude Cowork usage study. Those counts cannot serve that purpose. The sample was rate-capped, meaning Anthropic collected a fixed maximum number of sessions per hour instead of a fixed percentage of traffic. Anthropic says the sampled session and organization counts therefore do not reflect total Cowork usage or growth. The cap also tilts the mix by time of day: usage during busier hours is somewhat underrepresented relative to quieter hours. She can report category percentages as shares of sampled sessions, but she should not present the counts as adoption or growth figures.